**A gradual ramp, a batch cap, and an advisor check: whose list is it?**

Heavy Claude API traffic gets shifted in stages. Batch requests ask for no more than 128,000 output tokens. A rejected advisor is replaced, and the code is ready for encrypted advice. Changes to the system prompt or tools wait for new conversations. Taken together, those items describe what a team adds to the shared Claude Sonnet 5.6 migration steps when its current model is Claude Sonnet 5.5. The gradual traffic move appears on no other starting model's checklist.